A user of Claude Desktop Code sessions can make any path readable again, even their entire home folder, after an administrator turns on `blockReadsOutsideWorkingDirectories` to limit reads beyond the working directories. This works only from the user's own Claude Code settings, since a settings file tracked in a git repository has no power to re-open paths. The block can also be loosened by two Claude Code policy keys. To restore reads for shell commands, the user lists the path in `sandbox.filesystem.allowRead`; to cover file tools along with shell commands, the setting is `permissions.additionalDirectories`.